The SignNow MCP server for Claude, which connects Claude to a user's SignNow account for electronic-signature work, provides 16 tools. Six of them are:

```
list_all_templates
list_documents
send_invite
create_from_template
send_invite_from_template
update_document_fields
```

The other ten consist of six tools whose names contain `create_embedded` and four whose names begin with `get_`.